Filling in a runbook for a ski-resort lift-pass system, an engineer reaches the row titled "tamper check on Anthropic's access history failed" and needs to list what tampering it could indicate.

The check verifies Claude Platform's transparency log against a checkpoint the company saved, a signed statement of the log's size and root hash. The log is a beta part of Access Transparency, available to eligible customers. Verification against that checkpoint fails when:

- an event committed to the log was later deleted or rewritten there, or
- the company is served a different history from the one it was served before.

A teammate proposes a third worry, an event slipped in among last month's entries. New entries can only be appended, so an event cannot be inserted into history the company has already verified. All of this protection rests on holding the earlier checkpoint.